**NetSuite, Ramp, Microsoft 365 and Snowflake connectors for Claude**

Connectors give Claude access to tools a team already uses, and four of them serve distinct finance needs:

- **NetSuite** provides GL (general ledger) detail, balances, and budget lines for close and variance questions.
- **Ramp** provides spend data for a closer look at a variance.
- **Microsoft 365** provides workbooks, templates, and past commentary in SharePoint or OneDrive.
- **Snowflake** provides actuals and budget tables, if finance reports from a data warehouse.

A team whose books are in QuickBooks, Xero, or another system can browse all finance connectors.